Having finished the browser side of a Zoom chat assistant, a solutions architect at a utility company now has questions about server work and overall design. He has been relying on the `virtual-agent/web` skill in the Zoom plugin from Anthropic's knowledge-work-plugins repository, which covers Zoom Virtual Agent web embeds. The skill chains to other skills in the same plugin, each for a particular kind of question.

For product-level architecture and drift checks, it points to the parent virtual-agent skill at `../SKILL.md`. Contact Center web context lives in the contact-center/web skill at `../../contact-center/web/SKILL.md`. Backend workflows go to the oauth skill at `../../oauth/SKILL.md` and the rest-api skill at `../../rest-api/SKILL.md`.

His server questions therefore belong with the oauth and rest-api skills, while his design review belongs with the parent virtual-agent skill.